**Memo to a new teammate: changing the agent is different from talking to it**

Welcome aboard. Our Go service uses Claude Managed Agents through the Anthropic Go SDK's beta namespace, `client.Beta`, and two operations are easy to confuse at first.

The first is an update to the agent, the persistent object that stores the model, system prompt and tools. You cannot edit a version in place, since each one is immutable. An update that changes the agent gives it a new version, and you find the new number on the object that the call returns, after checking the error:

```go
params := anthropic.BetaAgentUpdateParams{
    Version: anthropic.Int(agent.Version),
    System:  anthropic.String("You are a helpful coding agent. Always write tests."),
}
updatedAgent, err := client.Beta.Agents.Update(ctx, agent.ID, params)
if err != nil {
    panic(err)
}
fmt.Printf("New version: %d\n", updatedAgent.Version)
```

The second is an instruction to a session, which is started from an existing agent. A task such as "Review the auth module" travels as a user message event. You pass the context, `session.ID` and params whose `Events` slice holds that event; a result and an error come back:

```go
_, err = client.Beta.Sessions.Events.Send(ctx, session.ID, anthropic.BetaSessionEventSendParams{
    Events: []anthropic.BetaManagedAgentsEventParamsUnion{{
        OfUserMessage: &anthropic.BetaManagedAgentsUserMessageEventParams{
            Content: []anthropic.BetaManagedAgentsUserMessageEventParamsContentUnion{{
                OfText: &anthropic.BetaManagedAgentsTextBlockParam{Text: "Review the auth module"},
            }},
        },
    }},
})
if err != nil {
    panic(err)
}
```

So a standing rule like "always write tests" goes into the system prompt through `Agents.Update` with the agent ID, while today's task goes through `Sessions.Events.Send` with the session ID. If you plan to read the session's event stream, open it before calling `Send`, because it shows only events that occur after it opens.